A CAD plugin vendor already runs open-source tooling that watches tile-based signed logs, configured with one key string per log. An engineer there asks whether Anthropic's log of access events needs a conversion script before it can be added.

For the ECDSA key, it does not. The Access Transparency transparency log (beta, read through the Compliance API) follows the C2SP tlog-tiles format. `GET /v1/compliance/transparency_log/keys` returns a `verifier_key` for each key, a note-verifier string of the form `<origin>+<key_hash>+<base64 key>`. When the entry's `algorithm` is `ecdsa_p256_sha256`, any tlog-tiles tooling that supports ECDSA note keys accepts that string. The Go module `github.com/transparency-dev/formats` is one example.

The engineer confirms that the tooling supports ECDSA note keys, picks the `ecdsa_p256_sha256` entry, checks its `fingerprint` against Anthropic's published key fingerprints and copies the string. An `ml_dsa_65` entry uses a different type identifier and is skipped where unsupported.